**Reviewer flagged "request injection" on our MCP tunnel. Isn't access locked to Anthropic?**

Claude Enterprise. I figured that restriction closed the issue.

**Answer:** The reviewer has a point. Anthropic does restrict tunnel access, and that keeps out callers on the internet. It leaves one path open: a system positioned between Anthropic and your proxy can send requests of its own to the proxy despite the restriction.

The TLS session doesn't fill that gap, since it offers no proof that a given request originated with Anthropic. The fix sits on your side. Every MCP server behind the tunnel must authenticate its callers itself, which means requiring OAuth sign-in on each one.